Tomás is building a meeting-minutes tool in C++ for his housing co-op. Each line should record who spoke, what they said and when, and he wants to know what a single caption event can tell him.

In the Zoom Video SDK for Windows, as documented in the partner-built Zoom plugin in anthropics/knowledge-work-plugins, a live transcription message arrives as an `ILiveTranscriptionMessageInfo` with five methods:

| Method | Returns | Gives |
|---|---|---|
| `getMessageContent()` | `const zchar_t*` | The transcribed text |
| `getSpeaker()` | `IZoomVideoSDKUser*` | The speaker's user object |
| `getTimeStamp()` | `unsigned long long` | The message timestamp |
| `getMessageType()` | `ZoomVideoSDKLiveTranscriptionOperationType` | Interim or final |
| `getMessageID()` | `const zchar_t*` | A unique message ID |

The plugin's example checks the speaker pointer before reading the name:

```cpp
IZoomVideoSDKUser* speaker = info->getSpeaker();
if (speaker) {
    msg.speakerName = speaker->getUserName();
}
```